Organizations using customer-managed encryption keys, a HIPAA-ready configuration, or zero data retention were among those that could not yet get Claude Enterprise's automatic model selection when its beta began on December 14, 2026. A separate exclusion applies to individual members: those on Efficient mode don't have access. Both restrictions concern the model router that Anthropic lists in the model picker as Auto.